# Finance questions about Claude spend, answered with the Usage and Cost Analytics API

**Can we see which claude.ai project drove last month's bill?**
In a Claude Enterprise organization, yes. The Usage and Cost Analytics API (beta) can split both cost and token usage by claude.ai project and by project tag, which supports chargeback to the teams that own those projects.

**Is it a record of past spend?**
Yes. It reports historical token usage and cost, cut along whichever dimensions you request: model, workspace, API key, or the user or service account behind each request. A Claude Console organization gets data similar to the Console's Usage and Cost pages.

**Where do the dollar figures come from?**
`GET /v1/organizations/analytics/cost` returns cost in USD. Its companion, `GET /v1/organizations/analytics/usage`, returns counts of tokens and requests.

**We have both an Enterprise organization and a Console organization. Is that two builds?**
One integration is enough, because the endpoints, parameters and response fields are identical for both. The credential you send is what depends on the organization type.

**What does the Enterprise side need for access?**
A key carrying the `read:analytics` scope. The primary owner first enables the Analytics API in claude.ai and then creates the key there. For a report that spans a parent organization's child organizations, the `read:analytics` key must be created at the parent level.

**Which other reports are possible?**
Spend can be attributed by workspace, API key, model, service tier or requesting identity. Results can be ranked by tokens, requests or cost to surface the heaviest consumers. Trends can be charted in buckets of a day, an hour or a minute for dashboards and finance reports.